**How to set up structured graph extraction with the Anthropic Python SDK**

These steps follow the Claude Cookbook knowledge graph guide (March 23, 2026) and end with a function that turns a text into typed entities and relations.

1. Install the packages.

```
pip install anthropic requests networkx matplotlib python-dotenv pydantic
```

2. Call `load_dotenv()`, create the client and name two models. Haiku (`claude-haiku-5-5`) does the high-volume, schema-constrained extraction, where speed and cost count for more than nuance. Sonnet (`claude-sonnet-5-5`) is kept for entity resolution (merging different names of one entity) and summarization, where conflicting evidence from several documents has to be weighed.

```python
from typing import Literal
import anthropic
from dotenv import load_dotenv
from pydantic import BaseModel

load_dotenv()
client = anthropic.Anthropic()
EXTRACTION_MODEL = "claude-haiku-5-5"
SYNTHESIS_MODEL = "claude-sonnet-5-5"
```

3. Describe the output as Pydantic models. The `Literal` restricts every entity to one of five types.

```python
EntityType = Literal["PERSON", "ORGANIZATION", "LOCATION", "EVENT", "ARTIFACT"]

class Entity(BaseModel):
    name: str
    type: EntityType
    description: str

class Relation(BaseModel):
    source: str
    predicate: str
    target: str

class ExtractedGraph(BaseModel):
    entities: list[Entity]
    relations: list[Relation]
```

4. Pass the top-level model to `client.messages.parse()` as `output_format`. The prompt here is shortened to its opening, and the full version adds guidelines on entities, descriptions, predicates and relations.

```python
EXTRACTION_PROMPT = """Extract a knowledge graph from the document below.
<document>
{text}
</document>"""

def extract(text: str) -> ExtractedGraph:
    response = client.messages.parse(
        model=EXTRACTION_MODEL,
        max_tokens=4096,
        messages=[{"role": "user", "content": EXTRACTION_PROMPT.format(text=text)}],
        output_format=ExtractedGraph,
    )
    return response.parsed_output
```

This mechanism is called structured outputs. The response is guaranteed to validate against the schema, and `response.parsed_output` holds it as a typed Python object, so the function needs no regex parsing, meets no JSON decode errors and carries no defensive `isinstance` checks.